**Why bother with an API for Claude Tag Bundle credentials? I assumed you enter a key once and forget about it.**

The API is there for the work that comes after that first entry. A Claude Tag Bundle holds the credentials that Claude uses to call outside services from Slack, and the Claude Tag API lets your own systems manage them. A deployment pipeline or a secrets manager can add credentials and rotate their secrets, with no person retyping anything.

It also covers governance. You can audit which credentials a given Bundle holds, and you can make Claude stop using a credential when that access should end. These operations are in beta (header `experimental-claude-tag-2026-10-21`) and are limited to Claude Enterprise organizations.